The Virtual Agent Knowledge Base Sync Pipeline use case in the partner-built Zoom plugin for Claude (repository anthropics/knowledge-work-plugins) names a skill chain, meaning an ordered list of the plugin's skills to use for the task. It has three entries. `virtual-agent` comes first, `zoom-rest-api` second and `zoom-oauth` third. The pipeline keeps external knowledge content synchronized for Zoom Virtual Agent responses.